`capp_` and `apr_` are the two ID prefixes used when managing domain entries, the host allow and block rules of Claude Tag. A `capp_` ID, such as `capp_011CZkZjLP1cWxj5EtMmdgbq`, identifies the Bundle, and an `apr_` ID, such as `apr_01Tk7mWb4XcQ9dF2yLs8Vn3e`, identifies one entry within it. A Bundle's entries apply where the Bundle is attached, so attach it to every channel or workspace that should follow them. These calls belong to the beta Claude Tag API, available to Claude Enterprise organizations only.